An outbound allowlist has to leave room for the Anthropic API on port 443, for `claude.ai` and `downloads.claude.ai`, for DNS and OS update mirrors, and for whichever cloud services the machine uses. It must also include each host and port that sessions call, with the Anthropic hosts allowed by default among them. Without an allowlist, outbound access stays open except for the internal ranges sessions have no need of, which you block. These rules govern the machine running Claude Code's self-hosted Agent Proxy, now in public beta.